The RSVPify connector for Claude includes cloning tools, each named with the `clone_` prefix followed by the kind of item. Six of them appear on its Claude marketplace listing:

```
clone_block
clone_campaign
clone_event
clone_form
clone_seating_chart
clone_section
```

The names refer to blocks, campaigns, events, forms, seating charts and sections in RSVPify, the event operations platform that the connector links to Claude.